USD 50,000 for data security incidents, or 12 months of fees paid (USD 2,400 in the sample contract), is the proposed replacement for a vendor liability cap set at only three months of fees. The suggested clause limits the vendor's total liability to whichever is greater: fees paid in the twelve months preceding the claim, or USD 50,000 where the claim arises from a data security incident. The recommendation appears in `flagged-summary-saas.md`, the worked example for the contract-review skill in Anthropic's Small Business plugin.